# From CLI command to HTTP request: what `beta:agents list` maps to

Suppose you have been exploring agents from the terminal with `ant`, the Claude API's CLI, and now need to know the underlying HTTP call in order to reproduce it in another client. The CLI can show you that mapping. Put the global `--debug` flag in front of the resource and action:

```bash
ant --debug beta:agents list
```

An example trace begins as follows:

```text
GET /v1/agents HTTP/1.1
Host: api.anthropic.com
Anthropic-Beta: managed-agents-2026-04-01
Anthropic-Version: 2026-10-21
Authorization: Bearer <REDACTED>
...
```

Each part of the request can be read off directly:

| Part of the request | Value in the example trace |
| --- | --- |
| Method and path | `GET /v1/agents` over HTTP/1.1 |
| Host | `api.anthropic.com` |
| Beta header | `Anthropic-Beta: managed-agents-2026-04-01` |
| Version header | `Anthropic-Version: 2026-10-21` |

The path deserves a second look. The command says `beta:agents`, yet the URL is plain `/v1/agents`; the beta opt-in travels in the `Anthropic-Beta` header. `ant` supplies that header by itself for resources in the `beta:` namespace, which includes agents, so nothing on the command line mentions it. The `--beta <header>` flag exists only to override the default, for instance to opt into a different schema version.

A trace records one exchange, with only the values that this particular call used. For the full definition of an endpoint, turn to the Claude API reference. It documents every resource that `ant` exposes and gives the endpoint-specific parameters, the request fields and the response schemas.